**Q: Adspirer only handles Google and Facebook, correct? We also sell on Amazon and Walmart.**

That's not correct. The Adspirer agent, a plugin on the Claude marketplace, lists retail media on Amazon PPC (pay-per-click) and Walmart Connect, so both of your retail channels are named. Its listing sorts the rest of the coverage by type of advertising. Search and shopping campaigns run on Google Ads and Bing Ads. Paid social covers Facebook Ads Manager, Instagram and TikTok. B2B lead generation, aimed at business buyers, is on LinkedIn. ChatGPT Ads is included too. The listing sums this up as "PPC, paid search, paid social and retail media in one agent."